**Q: The Claude plugin I built skips a step in our review. Do I have to rebuild it?**

No, you can refine the one you have. Tell Claude what is off, and it can update the plugin. You then save the plugin again. The same approach applies when criteria need adjusting or the output format isn't right.

Problems like this surface when you run the plugin's skills (its packaged knowledge and workflows) on real work, so keep using it and refine as you go. It can also help to look through the files after Claude builds them, because reading them can reveal gaps early.